Marisol runs a two-person ceramics studio and spends Sunday evenings opening one social app after another to post the same new glaze photos. She would like to handle the whole job from a single conversation. The Claude marketplace lists a social-media plugin called Antwork, at claude.com/marketplace/plugins/antwork. According to its listing, Antwork lets users plan, draft, schedule and publish posts across 14 networks from chat. That covers each stage Marisol now does by hand: deciding what to post, writing it, choosing when it goes out and publishing it. To get it, she opens the Antwork page in the marketplace and uses the "Add to Claude" button, which opens in a new tab.